Destroy order is one of the key gotchas listed in the Zoom plugin's Windows Custom UI example for the Zoom Meeting SDK (anthropics/knowledge-work-plugins). The example states that the order matters and gives it as "elements first, then container, then manager". Elements are the video tiles for the active speaker and gallery participants, the container is the `ICustomizedVideoContainer`, and the manager is the `ICustomizedUIMgr`.

```cpp
pVideoContainer->DestroyAllVideoElement();
pCustomUIMgr->DestroyVideoContainer(pVideoContainer);
DestroyCustomizedUIMgr(pCustomUIMgr);
```